A summary compresses earlier results, and in doing so it may lose a statement or reverse it. For that reason a judge about to lean on or dispute an earlier result goes back to the worker's answer file first and uses its actual content, not the summary's paraphrase. This applies when rewriting the summary, writing a line in the claims ledger, choosing a target or deciding to conclude. The math-proof plugin in Anthropic's claude-plugins-official repository calls this the retrieval rule of `/math-proof:siege`.